A team running a ticket-triage service for a bike rental company wants to see what the Claude API actually sent for a message's `id` before treating it as a plain Java string.

In the Anthropic Java SDK, a response property's raw JSON value is reached through a method with the property's name prefixed by an underscore. For `id`, that method is `_id()`. It returns a `JsonField`, from the class `com.anthropic.core.JsonField`, which wraps the value as it appeared in the JSON response. Here `client` is an `AnthropicClient` and `params` is a `MessageCreateParams` instance:

```java
import com.anthropic.core.JsonField;

JsonField<String> id = client.messages().create(params)._id();
```

The returned field can then be examined. `id.isMissing()` reports that the property was absent, `id.isNull()` reports a literal null, and `id.asString()` checks whether the value was provided as a string.